**Tracing a tool part back to its Managed Agents event**

A `tool_call_response` part on a Claude Managed Agents OpenTelemetry span came from one of four result events: `agent.tool_result`, `agent.mcp_tool_result`, `user.tool_result` or `user.custom_tool_result`. A `tool_call` part that includes `anthropic_mcp_server_name` came from `agent.mcp_tool_use`. The other sources of `tool_call` are `agent.tool_use` and `agent.custom_tool_use`. In every case, a single event corresponds to a single message part in the format of the GenAI conventions.